**Measuring the tokens that compaction uses**

A developer who wants to know which model performed a context compaction, or how many tokens it used, needs to go one level down in the Claude API's OpenTelemetry trace. Each model request made for the compaction gets its own `anthropic.model_request` span, and that span holds the model and the token usage. These spans are nested under `anthropic.compaction`, the span that represents the compaction in Messages API requests and Managed Agents sessions alike.